**Lazy AI: Building Web Applications Through Conversation**

Professional web development has traditionally often required formal training and coding experience. Lazy AI, a software platform profiled in an Anthropic customer case study, saw an opportunity to make app creation accessible to a broader audience, including people with limited technical skills. Its approach was to automate complex tasks, such as cloud deployment and code generation, so that a user could build a functional web application through simple conversational prompts.

To do this, Lazy AI integrated Claude 3.5 Sonnet, an Anthropic model, into its platform for coding tasks. The integration allowed Lazy AI to do three things:

- generate full-stack web apps from user prompts
- automate cloud deployment processes
- improve code quality and reduce errors

The company had two groups in mind. Automating the complex steps would open development to new audiences, and it would also allow experienced developers to focus on more complex, high-value tasks.

Peter Szalontay, Co-Founder & CEO at Lazy AI, described the aim in terms of community: "We wanted to create a global community where building software is fun and accessible. Whether users want to experiment, create for fun, learn, or—as we ourselves do—use these skills for business, Lazy AI is the perfect playground." His list of purposes covers hobby use, education and commercial work, and he counted Lazy AI itself among those using the skills for business.